A recent complaint, protected leave, protected class combined with timing, a whistleblower issue, thin documentation, a comparator, and a promise in a contract or handbook: these seven items count as high-risk flags for an employee termination in Anthropic's employment-legal plugin. Whenever a non-lawyer has not yet had an attorney look at the termination, any of them that came up must be described in detail for the attorney. The list appears in the attorney brief of the `termination-review` skill in the claude-for-legal repository.